**Q: I'm new to cobrowsing. With the Zoom Cobrowse SDK, how does the support agent end up in the right customer's session?**

They are matched by a PIN code, and in the auto-generated PIN flow Zoom creates that code for you. The get-started guide in the Zoom plugin (anthropics/knowledge-work-plugins) lays out four steps. First, the customer clicks "Start Support Session" on the customer page. Zoom then generates a 6-digit PIN, which is displayed to the customer. The customer shares the PIN with the agent, and the agent enters it to connect. The guide also describes an alternative, Bring Your Own PIN (BYOP), in which your app supplies a custom code instead.